Platform choice matters for anyone who wants domain lists on a Claude agent's toolset rather than in a Messages API request. Claude Models on Google Cloud (Anthropic managed), Claude Platform on AWS and the Claude API are the three platforms that list this option, each at Beta status and each for all models. With the `managed-agents-2026-04-01` header, `allowed_domains` or `blocked_domains` can be set there for `web_search` and `web_fetch` through Claude Managed Agents.